**A known-good coding agent definition to copy**

*Before I customize anything, I'd love a working Python example of a coding agent in Claude Managed Agents. What goes in it?*

This is the agent from Anthropic's quickstart for the beta, written with the Python SDK:

```python
from anthropic import Anthropic

client = Anthropic()

agent = client.beta.agents.create(
    name="Coding Assistant",
    model="claude-opus-5-6",
    system="You are a helpful coding assistant. Write clean, well-documented code.",
    tools=[
        {
            "type": "agent_toolset_20260401",
            "configs": [
                {"name": "web_search", "enabled": False},
                {"name": "web_fetch", "enabled": False},
            ],
        },
    ],
)

print(f"Agent ID: {agent.id}, version: {agent.version}")
```

Four arguments describe it: `name`, `model`, `system` (the system prompt) and `tools`. The `agent_toolset_20260401` entry enables the prebuilt tools, here with both web tools off. The result exposes `agent.id` and `agent.version`, and you pass the ID when you create a session.